**Welcome note for a new on-call engineer: what your read-only role shows you**

Your role on Claude Platform on AWS has the AWS managed policy `AnthropicReadOnlyAccess`. It consists of the IAM wildcards `Get*` and `List*` plus `CallWithBearerToken`, which lets you authenticate with an API key. Here is how far that reaches when you debug.

You can open real content across all workspaces. That means downloading file contents and batch results, and reading skill contents, session conversation history and whatever memory stores hold.

You can also inspect settings and records. Every agent and environment is visible, along with each user profile in the account and the organization's usage and cost data. The organization's Activity Feed is readable too, but only if the Compliance API is on.

Four kinds of resource show you the object and withhold the secret:

| You can read | You never see |
| --- | --- |
| Vaults | Credential secrets |
| Webhooks | Signing secrets |
| Registered encryption key ARNs and metadata | Key material |
| The organization's telemetry destinations | Header values |

One area is outside the wildcards altogether: resources under Safety Cases. Every other API resource is readable.

Colleagues and services with `AnthropicInferenceAccess` or `AnthropicLimitedAccess` see the same things you do, because those two managed policies carry identical `Get*` and `List*` wildcards. Moving someone among these three policies therefore leaves their read access unchanged. If a role should read less, for example only models, we remove the managed policy and write a custom one that lists just the actions required, such as `aws-external-anthropic:GetModel` and `aws-external-anthropic:ListModels`.